**Pause**, in a Claude project's **Project settings > Advanced**, interrupts the project conversation and every running cloud thread. New threads, scheduled task runs, and messages are blocked until you click **Resume**, either in the same place or on the banner that replaces the message box. After resuming, a paused thread continues once you send it a message. Threads running on your computer aren't stopped by a pause; click the laptop icon in such a thread's header and select **Disconnect**. Projects are in public beta on Pro, Max, Ultra, Team, and Enterprise.